**Our harness for a Claude API eval already writes an overall score field. Recalculating it by hand feels paranoid. Why would I bother?**

Because aggregate fields are where phantom breakthroughs come from. Two mixups are typical: a mean confused with a sum, and a per-rep figure confused with a per-case one (a rep is one repeat run of a case). Suppose the baseline averaged a case's two reps while the new run summed them. The new variant would appear to double the score without being any better.

Recompute the headline number yourself from the raw per-case `grade` values, and report that result. Don't trust the aggregate field on its own.